A developer of a real-estate search assistant writes a nightly cleanup job that removes the agent's saved notes about listings that have sold. She plans the job's access around `memoryStores.delete`, since the job deletes things.

That is the wrong permission on Claude Models on Google Cloud (Anthropic managed). In Google Cloud IAM, `memoryStores.delete` authorizes only `DELETE /v1/memory_stores/{memory_store_id}`, which removes a whole memory store. Removing one memory inside a store is authorized by `memoryStores.update`, along with updating the store and creating or changing a memory:

```
POST   /v1/memory_stores/{memory_store_id}
POST   /v1/memory_stores/{memory_store_id}/memories
POST   /v1/memory_stores/{memory_store_id}/memories/{memory_id}
DELETE /v1/memory_stores/{memory_store_id}/memories/{memory_id}
```

A caller without `memoryStores.update` receives an HTTP 403 error on these routes. The predefined roles `roles/claude.user` and `roles/claude.admin` include the permission, so the cleanup job works under `roles/claude.user`. It fails under `roles/claude.viewer`.